A contractor building a viewer on top of Anthropic's Compliance API already shows a list of conversations. When someone clicks a row, he wants the screen to display what was said in that conversation and which files were involved. The list call gave him chat metadata, and he needs the next level down.

Get chat messages is the endpoint for this:

```
GET /v1/compliance/apps/chats/{claude_chat_id}/messages
```

He places the identifier of the chosen chat in `claude_chat_id`, and the response holds two things for that specific chat: its message history and its file metadata. File metadata describes the files; the bytes themselves are fetched separately. For a file referenced in chat messages, the binary content comes from `GET /v1/compliance/apps/chats/files/{claude_file_id}/content`. His viewer can show the messages and file details from one call and download a file only when it is opened.